A language tutor has split her promo script into three parts and would like to start all three video renders at once to save time. She asks where the process actually begins.

In the QuickDesign skill's UGC video pipeline, from the quickdesign plugin in anthropics/claude-plugins-community, Segment 1 is generated first and sequentially. Its audio is later passed to the remaining segments, so they depend on it. The call is a standard Seedance 2.0 R2V (reference-to-video) generation with native audio:

```bash
quickdesign video generate \
  --provider seedance \
  --reference-image <seg1-ref.png> \
  --aspect-ratio 9:16 --duration <Ns> --resolution 1080p \
  --wait -o <seg1.mp4> \
  -p '<prompt using @Image1 reference syntax>'
```

`@Image1` is the prompt label for the reference image, and the duration is a whole number of seconds from 4 to 15. `--generate-audio` is on by default, so the tutor's command does not need to include it.